**Three clocks on an incoming cease-and-desist letter**

The `/ip-legal:cease-desist` skill, part of the ip-legal plugin in Anthropic's claude-for-legal repository, has a receive mode for triaging a cease-and-desist (C&D) letter that someone else has sent. Step 5 of that mode, deadline triage, has Claude separate three kinds of deadline.

The first is the date the sender wrote in the letter. The skill has Claude note it, while holding that it does not legally bind the recipient unless a specific statute gives it teeth. That is no licence to disregard it. In the skill's words, "Ignoring a stated deadline entirely is a choice, not a default." The skill also observes that filing usually follows silence, not the deadline date.

The second is the recipient's own internal decision deadline. It is typically the sender's date minus enough time to draft, review and approve a response, and Claude is told to flag it on the calendar.

The third group is the legal deadlines: the statute of limitations on any underlying claim, contractual cure periods and forum-specific timelines.

All three are recorded under a Deadlines heading in the triage memo that the skill writes next. Directly after them comes a checklist titled Immediate actions, with five items:

```markdown
- [ ] Legal hold issued — [yes/no]
- [ ] Matter created in log — [yes/no/TBD]
- [ ] Counsel assigned — [who]
- [ ] Insurance tendered — [yes/no/N-A]
- [ ] Internal escalation — [who/when]
```

Each line records a status or a responsible person, and the escalation line records both who and when.